**`claude mcp add-from-claude-desktop` on WSL**

`claude mcp add-from-claude-desktop` is the Claude Code command that imports MCP (Model Context Protocol) servers from a Claude Desktop config file.

```bash
claude mcp add-from-claude-desktop
```

Version 2.1.333 changed how it behaves on WSL, the Windows Subsystem for Linux. It now skips two kinds of server: those with values that look like Windows paths, and those whose values use unset variables. Each skipped server is named. The command also states which config file it is importing from.